**The four cache breakpoints in a Claude Messages API request**

Cache breakpoints, set with `cache_control`, mark where cached segments of a prompt end in Claude prompt caching. One Messages API request can use all four of them to cache these segments separately:

1. Tool definitions
2. Reusable static instructions in the system prompt
3. Knowledge base documents supplied as RAG (retrieval-augmented generation) context
4. Conversation history

This layout suits RAG applications with large document contexts, agent systems that use multiple tools, and long-running conversations that need to maintain context.